**I raised a member's limit through the API, so why is their request for more budget still pending?**

*Claude Enterprise org. I called `POST /v1/organizations/spend_limits`, the new cap was written, and I assumed the request would close itself.*

That assumption doesn't hold. In the Spend Limits API, spend limits and spend limit increase requests (a member's ask for a higher cap) are two separate resources. `POST /v1/organizations/spend_limits` writes the per-user override and does nothing to a pending request, which stays exactly as it was. To resolve the request, act on it directly with `POST /v1/organizations/spend_limit_increase_requests/{id}/approve`, which also writes the override, or turn it down with `POST /v1/organizations/spend_limit_increase_requests/{id}/deny`. All of these need the `write:spend_limits` scope on an Enterprise Admin API key.